**Q: Is there a worked example from Anthropic for turning plain-language questions into SQL?**

Yes. The Claude Cookbook has a guide titled "Text to SQL with Claude", written by Mahesh Murag and published on September 23, 2024. It shows how to convert natural language queries to SQL with Claude, and its code is in Python.

Three techniques headline the guide. RAG (Retrieval Augmented Generation) handles more complex database systems. Chain-of-thought prompting has its own stage in the walkthrough. Self-improvement covers iterating on the queries that Claude outputs. By the end, you should understand how to implement and refine Text to SQL tasks with Claude and have a framework that you can apply to your own projects.